`pia-generation`, a skill in the privacy-legal plugin of anthropics/claude-for-legal, assumes the jurisdictional scope specified in the user's configuration when it writes a Privacy Impact Assessment. It warns that privacy rules, assessment triggers and lawful bases vary materially by jurisdiction, contrasting GDPR, state consumer privacy laws and sectoral rules. If the processing activity, the controller or the affected data subjects fall under a different jurisdiction, the skill says its analysis may not apply as written.